**Four requests that make up a law firm billing review in Claude Cowork**

A review of one outside law firm takes four jobs, and a single message to Claude Cowork can request them all. It has Claude pull "the billing and matter data for this firm from the connected matter system", flag "entries that are off-pattern against our billing guidelines", "list every matter drifting against its budget with the variance and driver", and "draft the talking points for the relationship-partner conversation". In that order, these requests form the suggested outside counsel review prompt.